**Q: For coding agents, is a Claude Fable 5.1 advisor a better buy than simply turning up effort on Claude Opus 5.5?**

In Anthropic's test, the two bought about the same thing. On an internal agentic-coding benchmark, Claude Opus 5.5 at `high` effort ran the loop with a Claude Fable 5.1 advisor, through the beta advisor tool. It consulted about 1.4 times per attempt, and 4% of attempts received no advice.

The pairing scored 90.1%, 1.7 points above Opus 5.5 alone at the same effort, a gain at the edge of run-to-run noise. It cost $2.92 per attempt, about 2.1 times the executor alone. Plotted against Opus 5.5's own effort curve, the pairing landed about on the curve.